**New here. I only use claude.ai in the browser, no terminal. Can I still get my custom skill evaluated?**

You can, and it takes two steps. First, open your skills list at claude.ai/customize/skills/yours and make sure `skill-creator` is turned on. That's Anthropic's skill for writing and testing other skills: it runs yours against test prompts you agree on, shows the results, and helps with revisions. Second, ask Claude to evaluate your skill.

In chat, `skill-creator` takes the test prompts one by one and presents the results in the conversation. The version of this test that includes a baseline run without your skill is available in Cowork and Claude Code.